An engineer for a beekeeping log app tries to send review files and conversation records to the company's Amazon S3 bucket, and the workspace save is rejected. He checks IAM and finds no fixed role names like `anthropic-efs-ingest`.

For Enterprise Frontier Safeguards (EFS), in beta, a bucket without fixed role names that is refused under **Safety Case and Transcript storage** starts with an ordinary repair: he fixes what the failed checks in the Claude Console list, then saves the workspace again.

Three outcomes go to the Anthropic account team instead:

- The only failed check starts with "Another organization's External Storage".
- The message says the bucket can't store Cases and transcripts.
- The message says storage can't be attached for transcripts yet.